**Q: When can I trust "zero dropped blocks" in a Claude API preserved-thinking test?**

Trust it only when the test slice, your set of captured conversations, replays thinking on most turns. On models with preserved thinking, such as Claude Fable 5.2 or Claude Haiku 5.5, `drop_block` mode drops a replayed thinking block when the conversation before it was changed. If blocks go back on most turns and none is dropped, that zero is the result you want.

On any other slice, a zero is a broken measurement: too little was checked for it to mean anything. Look at the replayed-thinking counts alongside the drop count, and recapture with reasoning-heavy tasks or higher `output_config.effort` if thinking is sparse.